The Post-hoc Analyzer, the skill-creator plugin agent that proposes fixes for a skill that lost a blind comparison, gives every improvement suggestion one of three priority levels. A high suggestion would likely change the outcome of that comparison. A medium suggestion would improve quality but may not change win/loss. A low suggestion is nice to have and brings only a marginal improvement. In the JSON output the level appears in the `priority` field:

```json
"priority": "high"
```